**A colleague says advisors only exist in `multiagent_20261001`, and that `coordinator` is just for delegation. True?**

Not quite. The Claude Managed Agents API (beta) accepts both values of `multiagent.type`, and under either one an agent can delegate to subagents you list and can consult an advisor model for guidance. The real gap is elsewhere. A `coordinator` agent can't start workflow runs, which are programs the agent writes to run many agents in the background and combine their results, and it can't define subagents on its own. Those two abilities come with `multiagent_20261001`. Platform matters as well: Amazon Bedrock takes only `coordinator`, and advisor models aren't offered there.